# Code review: a tool entry for an MCP server

A developer submitted this tool object for a Model Context Protocol (MCP) server on protocol version `2026-07-28`. It is meant to be one item in the `tools` array that the server returns for `tools/list`, the request that clients use to discover tools.

```json
{
  "name": "calculate",
  "description": "Calculator"
}
```

**Fields.** The key fields of a tool object are `name`, `title`, `description` and `inputSchema`. Two of them are missing here, and the two that are present need work.

**Name.** The `name` identifies the tool uniquely within the server's namespace, and it is the primary key when the tool is executed. It should follow a clear naming pattern. Please use `calculator_arithmetic` instead of the bare `calculate`.

**Title and description.** The word "Calculator" is a human-readable label that a client can show to users, so it belongs in `title`. The `description` should be a detailed account of what the tool does and when to use it.

**Input schema.** Add an `inputSchema`, the JSON Schema that defines the parameters the tool expects. It makes type validation possible and records which parameters are required and which are optional.

The revised entry:

```json
{
  "name": "calculator_arithmetic",
  "title": "Calculator",
  "description": "Perform mathematical calculations including basic arithmetic, trigonometric functions, and algebraic operations",
  "inputSchema": {
    "type": "object",
    "properties": {
      "expression": {
        "type": "string",
        "description": "Mathematical expression to evaluate (e.g., '2 + 3 * 4', 'sin(30)', 'sqrt(16)')"
      }
    },
    "required": ["expression"]
  }
}
```

In this version, `expression` is a string and appears in the `required` list. Further tools, such as `weather_current`, can sit beside this one in the same array, each under its own name.